Aisha handles the books for a parent company and its two subsidiaries. This quarter one subsidiary billed the other for services, and a new server was charged straight to expense while a routine repair was recorded as an asset. She suspects each of these needs a second look.

The journal-entry-prep skill in Anthropic's finance plugin lists both kinds of problem among its 12 common errors. A missing intercompany elimination is an entry between entities that lacks a corresponding elimination, so Aisha should confirm that the subsidiary billing has one. Capitalization errors run in both directions: expenses that should be capitalized, and capitalized items that should be expensed. The server and the repair are candidates for each direction. The skill states that it does not provide financial advice and that qualified financial professionals should review entries before posting.